`injection_location` has two different default rules when an `environment_variable` credential is created in a Claude Managed Agents (beta) vault. The object selects where the secret replaces its placeholder in outbound requests, through the booleans `header` and `body`. If the object is provided, each field left out of it becomes `false`, so `{"header": true}` yields a header-only credential. If the create call leaves out the whole object, substitution is enabled in both the headers and the body.